A job that must measure 8,000 prompts within one minute would exceed the Start usage tier, which permits 5,000 such calls per minute, but it fits the Build tier, where the cap is 10,000. A job making 15,000 calls in a minute needs Scale and its cap of 20,000. These doubling figures are the requests-per-minute rate limits for Claude's token counting endpoint, `/v1/messages/count_tokens`, which estimates input tokens before a message is sent.